Sectioning is an approach to parallelization in Anthropic's "Building Effective AI Agents" guide, in which separate model calls handle separate parts of a job at the same time. The guide offers two examples. In the first, guardrails are implemented by having one model process user queries while another screens for inappropriate content. In the second, evaluations are automated, with each call evaluating a different aspect of model performance.